**What each added language costs a moderation system**

Supporting another language usually adds work. With human moderators, it means hiring people fluent in that language. With traditional machine learning, it typically means another model or a heavy translation process. An application that needs multilingual support but does not want to maintain separate models has a strong reason to use Claude, whose multilingual capabilities let it classify content across various languages without either burden.